Although the `claude-api` skill comes bundled with Claude Code, it is not limited to Claude Code. It is an open-source Agent Skill that keeps Claude up to date on API reference material, SDK documentation, and best practices. Any environment that supports Agent Skills can install it from the Anthropic skills repository at https://github.com/anthropics/skills, for example with `npx`:

```bash
npx skills add https://github.com/anthropics/skills --skill claude-api
```